**Pulling Zoom Virtual Agent transcripts and survey data falls under a single read scope, right?**

Yes, going by the classic OAuth scopes reference that ships with the Zoom plugin in Anthropic's knowledge-work-plugins repository. That reference describes `zva_report:read` as "View zva engagements", where ZVA stands for Zoom Virtual Agent. Both Get ZVA transcripts and Get ZVA Surveys are associated with this scope. It also covers three more APIs: Get ZVA query details, Get ZVA variable details and Get ZVA engagements. Note the spelling, since it uses an underscore (`zva_report`), unlike the knowledge base scopes such as `zva:write:km_kbs`.